**The Affinity MCP Server's Tools, Compared by Group**

The Affinity MCP server, which connects Claude to the Affinity by Canva desktop app, provides eleven tools. They sort into three groups of unequal size.

| Group | Count | Tools |
|---|---|---|
| Scripts | 4 | `execute_script`, `list_library_scripts`, `read_library_script`, `save_script_to_library` |
| Rendering | 2 | `render_spread`, `render_selection` |
| SDK-related | 5 | `list_sdk_documentation`, `read_sdk_documentation_topic`, `search_sdk_hints`, `add_sdk_hint`, `report_sdk_issue` |

Rendering is the smallest group. Its two tools share the prefix `render_` and differ in the word that follows, which is `spread` in one case and `selection` in the other.

The script group sits in the middle with four tools. Three of them carry the word `library` in their names: `list_library_scripts`, `read_library_script` and `save_script_to_library`. The remaining one, `execute_script`, does not.

SDK-related tools, where SDK stands for software development kit, make up the largest group at five. Two names refer to documentation (`list_sdk_documentation` and `read_sdk_documentation_topic`), two refer to hints (`search_sdk_hints` and `add_sdk_hint`), and one refers to issues (`report_sdk_issue`).

A pattern repeats across the script and SDK groups: each has one tool beginning with `list_` and one beginning with `read_`. The rendering group has neither. Adding four script tools, two rendering tools and five SDK-related tools gives the total of eleven on Affinity's Claude marketplace listing.